**Artifact sharing options by Claude plan**

Claude artifact sharing varies by plan. Sharing with anyone who has the link is offered on Free, Pro, Max, Ultra, Team and Enterprise. The Free plan adds two conditions: the artifact must be a doc, slides or a sheet, and the account must be at least 30 days old. Sharing with everyone in your organization, or with specific people in it, is a Team and Enterprise feature. Sharing with groups is limited to Enterprise.